The fhir-developer-skill in Anthropic's anthropics/healthcare repository gives a FHIR API two different authorization errors. It uses `401 Unauthorized` when the token is missing, expired, revoked or malformed, citing RFC 6750. It uses `403 Forbidden` when the token is valid but its scopes are insufficient for the request. The skill is part of the Claude for Healthcare plugin.